Lucía is building a fleet report for a university IT department and wants readable labels for where each computer's Claude Code policy comes from. The raw telemetry shows short codes she doesn't recognize.

Those codes are the values of `managed_settings.sources` in the `claude_code.managed_settings_resolved` OpenTelemetry event, available in Claude Code v2.1.274 or later. The attribute lists managed sources that deliver a policy key, highest priority first. Her lookup table needs these entries:

| Value | Meaning |
|---|---|
| `"remote"` | Server-managed or gateway-delivered settings |
| `"plist"` or `"hklm"` | The MDM or OS-level policy |
| `"file"` | Managed settings files and drop-ins |
| `"parent"` | Settings supplied by an embedding host |
| `"hkcu"` | The Windows HKCU registry value, when Claude Code selects it |

If her department distributes policy only as files, she can flag any machine that reports a value other than `"file"`.